**Q: What do `fetch_real_deck.py` and `make_analyst_docx.py` do in the knowledge-wiki quickstart? Needed?**

Both are optional. In the knowledge-wiki quickstart of anthropics/claude-quickstarts, they run after the main corpus fetch, in this order:

```bash
python3 fetch_data_room.py --tier=core
python3 fetch_real_deck.py
python3 make_analyst_docx.py
```

`fetch_real_deck.py` downloads 6 slides of a real board deck, about 1 MB. `make_analyst_docx.py` regenerates the Word note that already ships in `example_data/`, so skipping it still leaves you with that note.

Later, the notebook's normalize step adds two synthetic files to the corpus. It also adds the board deck, but only if you fetched it.